The skill `microsoft-uet-conversion-check` comes with Microsoft Ads Skills by PaidSync.ai, a Claude marketplace plugin, and it checks conversion tracking in Microsoft Advertising. One part of the check establishes whether the UET tag is installed and recording. Another part goes through each conversion goal and looks at its type, tracking status, count type, window and revenue setting.